A freight-scheduling dashboard has two panels, one for Claude's reasoning and one for its recommendation. Marcus, who maintains it, has been guessing which panel to open by searching the streamed words for phrases like "I need to". The guess often fails.

The Claude API's message stream states the kind of content directly. Each new content block begins with a `content_block_start` event, and `event.content_block.type` names the kind, such as `thinking`, `redacted_thinking` or `text`. In the Anthropic Python SDK, Marcus saves that value so that he knows which block has ended when `content_block_stop` arrives:

```python
current_block_type = None
for event in stream:  # stream from client.messages.stream(...)
    if event.type == "content_block_start":
        current_block_type = event.content_block.type
    elif event.type == "content_block_stop":
        print(f"Finished {current_block_type} block")
        current_block_type = None
```

Thinking on Claude Sonnet 5.5 is adaptive, so the model may skip it, most likely on easy prompts and at lower effort. His reasoning panel has to cope with no `thinking` block appearing.